**As far as I know, `timeout` on the `Anthropic` client is just a number of seconds. I'd love to fail fast on connecting, though. Am I stuck?**

No, a float is only one of two accepted forms. The `timeout` option in the Anthropic Python SDK also takes an `httpx2.Timeout` object, which gives more granular control, with separate `read`, `write` and `connect` values:

```python
import httpx2
from anthropic import Anthropic

client = Anthropic(
    timeout=httpx2.Timeout(60.0, read=5.0, write=10.0, connect=2.0),
)
```

Here `connect=2.0` is the short connection limit you are after. The import is `httpx2`, with the 2. Because the object is set on the client, it becomes the default for all requests made through that client, replacing the 10-minute default for non-streaming requests.